**Decision guide: which agent workflow pattern to use**

Anthropic's article "Common workflow patterns for AI agents—and when to use them" (March 5, 2026) gives a procedure for choosing among three patterns. Sequential workflows run tasks in a fixed order, parallel workflows run independent tasks across agents simultaneously, and evaluator-optimizer workflows refine an output through a generate-and-evaluate cycle.

**First, test a single agent.** Before picking any pattern, try the task as a single agent call. If the result meets the quality bar, the work is done. If it does not, identify where it falls short, because that shortfall indicates which pattern to reach for.

**Next, ask four questions.**

| Question | If the answer is yes |
|---|---|
| Can a single agent handle this task effectively? | Don't use workflows at all. |
| Does the task have clear sequential dependencies? | Use sequential workflows. |
| Can subtasks be processed independently and simultaneously, and would faster completion help? | Consider parallel workflows. |
| Does quality improve meaningfully with iterative refinement? | Consider evaluator-optimizer patterns. |

**After selecting a pattern, settle three matters.** Failure handling means defining fallback behavior and retry logic for each step. Latency and cost constraints determine how many agents can run and how many iterations are affordable. Measuring improvement requires a baseline set with a single agent, which shows whether the workflow actually helps.

**Keep complexity matched to actual requirements.** Anthropic states its best advice as "start with the simplest pattern that works." Parallel processing belongs in a design only when concurrent execution provides clear benefits, and an evaluator-optimizer loop belongs there only when it improves output quality in a way that can be measured.